`PreToolUse` hooks in Claude Code gained the ability to satisfy `AskUserQuestion` in version 2.1.85 (March 26, 2026). To do so, the hook returns `updatedInput` alongside `permissionDecision: "allow"`. The change enabled headless integrations that collect a person's answers through their own user interface and then supply those answers to Claude Code from the hook.